To make Ruby code easier to read and understand, three features work on how the code is presented: semantic highlighting, inlay hints and folding ranges. They sit alongside navigation and refactoring capabilities such as find references and rename symbol in a plugin for Claude Code. Built on Shopify's open-source implementation and listed in the Claude marketplace, the plugin offering these reading aids is Ruby LSP.